Parsing first and verifying afterward is the wrong order for a Claude Managed Agents (beta) webhook handler written in Rust. The verification step wants the raw request body, so the handler keeps that body in its original form and lets the SDK do the parsing. The parsed event arrives as the return value, after the signature and timestamp have been checked. All of this happens in `client.beta().webhooks().verify`:

```rust
let event = client.beta().webhooks().verify(&body, &headers)?; // body is still raw here
```